Cox Communications built a set of multi-agent systems, meaning systems in which several AI agents work together, for its business-to-business (B2B) marketing and sales funnel. All of them are backed by Claude through Amazon Bedrock. They cover lead validation and enrichment, campaign creation and brief execution, and seller enablement. Head of AI Eric Pace said in Anthropic's June 25, 2026 Q&A that the systems were running in production and starting to scale.